**Q: What do I gain or lose by moving from `chat_channel:read` to `chat_channel:read:admin` in a Zoom app?**

You gain four listed APIs and lose one. The classic OAuth scopes reference in the Zoom plugin (Anthropic's knowledge-work-plugins repository) describes `chat_channel:read:admin` as "View all users' team chat channels", whereas `chat_channel:read` is for the current user's channels. The admin scope adds List channel activity logs, List channel members (Groups), List account's public channels and Get retention policy of a channel.

It does not list List the members of a mention group, which `chat_channel:read` does. Note that List channel mention groups is a separate API, and it appears under both scopes.